A cosmetics brand manager must check every creator's caption before a launch and wonders which part of that checking he can hand off. Nicole Judson of Miro drew the line when she built the Influencer Content Reviewer with Claude Cowork. An influencer submitted a script or caption, and she ran it through as a first pass alongside the event brief: what to cover, how to reference products, naming conventions, and what was off-limits before the announcement. Judson told Anthropic the output cut review time in half and was reliably clean on brand consistency and brief adherence. She still stepped in for creative judgment: whether content sounded authentic to the creator's voice, whether the story landed, and whether the framing was on-brand without being stiff. Those things, she said, cannot be fully briefed into a system.